Suppose you add a connector through a Claude Enterprise MCP tunnel and no tools appear, although the tunnel's page in claude.ai looks fine. Begin by confirming directly that the tunnel client has a connection, before moving on to the organization, the certificate, the route and the URL path. The page can't answer this question for you, because its **Ready** status doesn't show the tunnel client's connection.